# How Commands Map to Skills in Claude for Legal

In Anthropic's Claude for Legal repository, a skill is a markdown file under `skills/`, and a command is the slash-prefixed name a user runs. Many commands share a name with a single skill. `/employment-legal:policy-drafting`, for instance, runs the policy-drafting skill to draft an employment policy with state supplements. Three other arrangements also occur.

One command can draw on several skills. In the commercial-legal plugin, `/commercial-legal:review` covers vendor agreements, NDAs and SaaS subscriptions through vendor-agreement-review, nda-review and saas-msa-review.

A single skill can also serve several commands. The employment-legal plugin's internal-investigation skill backs five of them:

```
/employment-legal:investigation-open
/employment-legal:investigation-add
/employment-legal:investigation-memo
/employment-legal:investigation-query
/employment-legal:investigation-summary
```

In order, they open a new internal investigation matter, add documents and notes to an open investigation, draft or update the privileged investigation memo, answer questions against the investigation log, and draft an audience-specific summary from the memo. The international-expansion skill follows the same pattern with two commands. `/employment-legal:expansion-kickoff` begins expansion planning for a new country, and `/employment-legal:expansion-update` updates the status of an expansion project already in progress.

Lastly, some skills have no slash command at all. The stakeholder-summary skill in commercial-legal translates a review into a summary for business stakeholders. In employment-legal, handbook-updates diffs changes to the handbook and flags their impact on state supplements.